**One onboarding credential for many workspaces**

*We run a dozen workspaces for customer traffic. Does our EFS onboarding script have to switch credentials twelve times?*

One credential is enough. The onboarding calls for Enterprise Frontier Safeguards (EFS), namely the user profile calls and the eligibility list calls, work with a credential for any workspace, provided that workspace is in the organization that carries your customers' traffic. Use CLI sign-in on your own machine, or a Workload Identity Federation token with the `workspace:developer` scope for a workload.

That flexibility doesn't extend to Messages API requests. Each of those goes through the workspace its credential acts on, and the wrong workspace can return a successful response without EFS.